**Q: I thought Claude Science session transcripts from the Compliance API disappear after 30 days. Is that right?**

No, the 30-day figure belongs to requests sent to models that Anthropic designates as Covered Models. Compliance API transcripts follow a different clock: they are kept for your organization's own retention period, which is 6 years by default.

These transcripts are read-only records of members' Claude Science sessions, available on Enterprise plans with the Compliance API enabled. Coverage is in beta, and some sessions aren't captured, including those in organizations with HIPAA compliance enabled. In organizations that use customer-managed encryption keys (CMEK), the transcripts are encrypted under the organization's key.